# Worked example: parallel web app tasks through Claude Code Remote Control

Dana maintains a web app in a git repository and wants to start several Claude Code tasks from her phone, with Claude using Chrome on her workstation. She runs a Remote Control server, the local process that creates sessions for claude.ai/code and the Claude app:

```bash
claude remote-control \
  --spawn worktree \
  --permission-mode acceptEdits \
  --settings ./remote-settings.json \
  --chrome
```

**`--spawn worktree`.** With no saved mode, the server would use `same-dir`, where all sessions work on one copy of the files and edits can conflict. In `worktree` mode each on-demand session has a separate git worktree. Her git repository meets the requirement, and a `WorktreeCreate` hook would also meet it. The third mode, `session`, does not suit her, because it serves a single session and rejects further connections.

**`--permission-mode acceptEdits`.** This sets the starting permission mode. A typo would stop the server at startup with a list of the valid modes. For the `default` mode she could also write `manual`.

**`--settings`.** The JSON file is given by path, after `remote-control`, and has the same precedence as `claude --settings`. She needs Claude Code v2.1.321 or later for it.

**`--chrome`.** Dana has Chrome integration enabled by default, yet the flag (v2.1.273 or later) still matters. Without `--chrome` or `--no-chrome`, the pre-created session and any session she starts from claude.ai/code or the Claude app begin with Chrome off. A session that the server starts for a project thread follows her default setting instead, except in `bypassPermissions` mode.